Claude calls a map-rendering tool for planners at a cycling tour operator. The developer screening those conversations wrote an image decoder for the tool's replies, but it never finds a picture to decode.

The screening runs on an AI security server for Inference hooks, available only to Claude Enterprise organizations. A tool's reply reaches it as a `tool_result` block whose `content` is the output as text, with multiple parts joined by newlines. Binary parts such as images are replaced by placeholder markers, and raw bytes are never sent. The decoder has nothing to work on and can go.

The same developer was searching the text for the word "failed" to spot broken calls. The block's `is_error` field says directly whether the tool call failed, and like `content` it is never `null`.